Some numbers in an eval run exist only per variant, with no per-example breakdown; a `train_score` taken from `summary.json` is one case. The hillclimb report can still display them, provided no example's `scores` contains that metric. Per-row data takes priority, so a variant-level value for a metric that examples already score has no effect on the report. The fallback location for these values in the hillclimb state schema (v2) is `variants[].metrics`.